# Code review: mock routes for beta calls in the Anthropic Rust SDK

The change adds a route table for a test server that stands in for the Claude API. It covers beta memory and user profile calls made with the Anthropic Rust SDK.

```text
POST   /v1/memories
GET    /v1/memory_stores/{memory_store_id}/memories/{memory_id}
PATCH  /v1/memory_stores/{memory_store_id}/memories/{memory_id}
PUT    /v1/user_profiles/{user_profile_id}
PATCH  /v1/user_profiles/{user_profile_id}/providers/google/data_controls
```

**Line 1.** Memories live inside a memory store, so the path is wrong. `client.beta().memory_stores().memories().create(MemoryCreateParams)` sends `POST /v1/memory_stores/{memory_store_id}/memories` and returns `BetaManagedAgentsMemory`.

**Line 2.** This matches `retrieve(MemoryRetrieveParams)`, which also returns `BetaManagedAgentsMemory`.

**Line 3.** Change the verb to `POST`, which is what `update(MemoryUpdateParams)` sends to this path. Its return type is again `BetaManagedAgentsMemory`.

**Line 4.** `client.beta().user_profiles().update(UserProfileUpdateParams)` uses `POST` as well and returns `BetaUserProfile`.

**Line 5.** `client.beta().user_profiles().providers().google().data_controls().update(DataControlUpdateParams)` is a `POST` too. Add a `GET` route on the same path for `retrieve(DataControlRetrieveParams)`. Both calls return `BetaGoogleManagedDataControls`.

**Missing memory routes.** The memories client has five methods (`create`, `retrieve`, `update`, `list` and `delete`), and the last two are not mocked. `delete(MemoryDeleteParams)` sends `DELETE` to the path on line 2 and returns `BetaManagedAgentsDeletedMemory`.

**Missing profile routes.** Add `POST /v1/user_profiles` for `create(UserProfileCreateParams)` and `GET /v1/user_profiles/{user_profile_id}` for `retrieve(UserProfileRetrieveParams)`, both returning `BetaUserProfile`. Add `GET /v1/user_profiles` for `list(UserProfileListParams)`, returning `Page<BetaUserProfile>`, and `DELETE /v1/user_profiles/{user_profile_id}` for `delete(UserProfileDeleteParams)`, returning `BetaDeletedUserProfile`.